**Zoom plugin: React Native Meeting SDK lifecycle**

The Zoom plugin for Claude, a partner-built plugin in the anthropics/knowledge-work-plugins GitHub repository, documents a recommended runtime flow for a React Native app that uses the Zoom Meeting SDK. The flow has six steps. The app wraps its tree in `ZoomSDKProvider`, runs `initSDK` once, and checks `isInitialized()` before meeting actions. The user then chooses `joinMeeting` as a participant or `startMeeting` as a host. After that the native Meeting SDK UI and session run, and `cleanup()` is called on app shutdown or logout.